**`UserPromptSubmit` and `UserPromptExpansion` timeouts (Claude Agent SDK)**

`UserPromptSubmit` and `UserPromptExpansion` hook callbacks in the Claude Agent SDK share the same handling when they exceed their timeout. Claude Code blocks the prompt and gives a message that names the hook and the timeout. The session itself continues. Earlier releases behaved differently: before v2.1.208, Claude Code ended the query with `error_during_execution` when a callback on either event timed out. The default timeout for `UserPromptSubmit` is 30 seconds.